**`MCP_INSPECTOR_API_TOKEN` and token disclosure**

`MCP_INSPECTOR_API_TOKEN` pins your own API token for the MCP Inspector (v2) web backend in place of a generated one. Pinning does not make the token private. The backend injects the token into the HTML served at `GET /` so that reloads and bookmarks keep working, and a custom token is disclosed there exactly like a generated one. Since anyone who can load the page can read it, the bind address matters more than the token's value.